**Can a web page read your Server Card?**

Three requests show whether a Server Card, the static JSON document describing a remote MCP server, is readable across origins. An `OPTIONS` request carrying an `Origin` has its status, `Allow-Origin`, `Allow-Methods` and `Allow-Headers` examined. A `GET` carrying an `Origin` has its `Allow-Origin` examined, plus `Expose-Headers`, which should include `ETag`. A real `fetch` from the page reveals whether the card can be read, and its `ETag` too. The MCP Inspector web client's hosting checks (2.21.0 onward) report these, in order, as **CORS preflight**, **CORS on GET** and **CORS (this browser)**.